A request to run mobile tests or to validate an APK is the kind of case meant for one particular skill in the Claude marketplace's Testing plugin. That skill takes Appium test scripts kept locally and runs them against devices on the Kobiton mobile testing platform, walking through uploading the app, selecting a device, parsing capabilities and executing locally. The plugin calls it run-automation-suite.